`read_only` and `read_write` are the policy lists that grant filesystem paths in the NVIDIA OpenShell quickstart for Claude Managed Agents, where OpenShell denies file access that `policy.yaml` does not allow. When your agent needs another path inside its sandbox, add it to whichever of the two lists fits. Two device paths have to stay writable through any such edit: `/dev/ptmx` and `/dev/pts`. Without write access to them, every bash call the agent makes fails.